Oliver writes the help articles for a software vendor, and it frustrates him that the company's trial support agent guesses at billing questions his articles already answer.

The customer-support breakout in Anthropic's agent-sdk-workshop repository shows how one system prompt line sends an agent to those articles. The starting `SYSTEM_PROMPT` in `config.py` includes "Search the knowledge base — most questions have a documented answer". On ticket T-1050, where a past-due customer disputes two $149 charges, this instruction leads the breakout's agent to the article `kb-duplicate-charges`, which says: "For past-due accounts specifically: the two charges are almost always the catch-up + current. Look at the dates before assuming it's a dupe."

With that guidance, the agent explains the two charges instead of refunding one. Oliver can run `./workshop breakout customer-support`, try T-1050, and see an article shape the reply.